**Handover note: open cost work on the warranty chatbot (Claude API)**

I'm moving to another project, and three input-token items remain for whoever takes over.

**The prompts have never been audited.** They were written for an older Claude model and copied across when we upgraded. That matters for the bill, because such prompts make a newer model over-work. For evidence to show a manager, use Anthropic's support-desk evaluation: prompts carried over without an audit cost noticeably more per ticket on the newer model with no change in accuracy, while the audited ones were cheaper and, in one migration, more accurate. Run the `prompt-audit` subcommand, which examines prompts, skills and tool descriptions. Its pattern tables are the reference for what counts as dated prompt text, and you'll get a report and a proposed diff to review. A project with a small, recently audited prompt surface could skip this step, but ours is large and unaudited.

**One tool returns far too much.** Our product lookup sends back every warranty on file, in the manner of `get_all_policies()`. Replace it with a narrow accessor shaped like `get_policy(claim_id)`. The repair-history tool has to return a list, so add `limit`, `fields` and `date_range` parameters to it.

**Manufacturer pages arrive with their boilerplate.** The bot fetches these pages to answer coverage questions. Dynamic filtering in the web fetch tool keeps that boilerplate out of the context.

Make one change at a time against the eval, and keep or revert each. Edits to `system` or `tools` should reach new conversations only. A conversation in flight would restart its cache and, on models that run the preserved-thinking check, would be left with invalid thinking blocks in its history.